**Q: Our Claude API bill is too high. Switch to a smaller model first, then tune the rest?**

Reverse that order. Begin with prompt caching and leave it on, since it only changes what you pay for tokens you were already sending. Next come input, agent-loop and output management. These change what the model sees or keeps, so they cost quality only when you overshoot. Effort and model selection go last, because they change what the model can do. Swapping models is the easiest lever to pull, but it directly limits the intelligence of your product. Work out where a task's tokens actually go before choosing among these levers, and check each change against an eval.